A platform lead ships three agents from one repository full of packaged procedures. The general assistant should have every procedure available, the document agent only a couple, and the plain Q&A bot none at all. She has been deleting folders per deployment to get that effect.

In the Claude Agent SDK these procedures are Agent Skills, and the `skills` option on `query()` controls which ones Claude can invoke in the main conversation. Passing `"all"` allows every discovered skill, a list of skill names allows only those, and `[]` allows none. One value per agent replaces the folder deletion. The option has limits: restricting the list doesn't restrict subagents or dispatching a skill by sending `/<name>` in a prompt, and the files of unlisted skills remain on disk, reachable through Read and Bash.